**400, 403, and 404 errors for a refused model ID in Claude for Outlook**

When an LLM gateway with `gateway_api_format: anthropic` or a Microsoft Foundry resource refuses the model ID that Claude for Outlook sent, the HTTP status determines the text in the chat pane:

- **400** starts with "Something went wrong with your request."
- **403** starts with "Access denied." On a gateway, the gateway's own message can follow.
- **404** names the model and says that it "isn't available in your organization's Claude setup. Ask your administrator to enable it."

Other statuses, and some gateway messages, show other errors.